**Which tool type should replace the one the model refused?**

The error response already holds the answer. When a Claude model doesn't support an Anthropic-defined tool type in a request, whether computer use or another tool, the Claude API returns a 400 `invalid_request_error` containing `does not support tool types` and the rejected type. Read further into that message: the types the model accepts are listed after the words `Did you mean one of`.